A new platform hire inherits several hosts and wants to know how git is configured for the scripts that clone repositories and save work. She has been adding debug prints to each script and starting test sessions to read the output.

The Claude Code self-hosted runner, which executes cloud sessions on your own infrastructure (public beta on Team and Enterprise plans), already reports this. On v2.1.280 or later, it prints a line at startup that begins:

```
[runner:git] lifecycle hooks:
```

The line shows four things in effect for git inside the `checkout` and `post-session` lifecycle hooks: the hooks path, the allowed protocols, the gpg programs, and the signing mode. She can read it after each restart to compare hosts or confirm a change. A runner before v2.1.280 set none of these git settings for its hooks.